`tools/call` in `mcpdo`, the experimental connect-once Model Context Protocol (MCP) client, accepts tool arguments in four styles: `key:=value` positionals, `--tool-arg key=value` pairs, one inline JSON object, or `--tool-args-json`. A single call uses only one of these styles. The inline JSON object and `--tool-args-json` are sent verbatim, while the two key-value styles are typed by the tool's input schema. This call uses the positional style:

```bash
mcpdo @my-server tools/call echo message:=hi
```